`thread_already_continued` and `thread_continue_in_flight` are 400 error codes of message threads, the beta Messages API feature (header `message-threads-2026-08-12`) that stores a conversation on the server. They decide the recovery after a dropped stream. When the stream of a continue request breaks before `message_stop`, the client first sends the same continue request again. If that retry returns either code, the client replays: it sends the full conversation from its own copy in a new request with `"thread": {"type": "create"}`.